One service, several Zoom products: that is what Priya, a solutions architect, is sketching on a whiteboard, and she wonders whether all the pieces can listen in the same place. In Zoom Rivet, each piece is a module with its own client, and `client.start()` bootstraps that client's receiver/server. The Rivet SDK skill in the partner-built Zoom plugin for Claude validated Zoom's sample repositories and found that multi-module samples use a unique port for each module.

Following the samples, Priya assigns a separate port to every module in her design and records which module owns which. The skill carried this finding into its own guidance as multi-module port segregation and webhook endpoint mapping. It also warns that some sample README commands imply a single port while the module receivers may actually use `base+1` or per-module ports.